A Model Context Protocol (MCP) tool's `inputSchema`, the schema for its arguments, gains several keyword families under SEP-2106 (created 2026-01-06, Final). It can use the composition keywords `anyOf`, `oneOf`, `allOf` and `not`; conditional schemas written with `if`/`then`/`else`; reference schemas using `$ref` and `$defs`; and any other valid JSON Schema 2020-12 keyword. All of them sit alongside `type: "object"`, which remains required. The current MCP specification and changelog override the proposal where the protocol has since changed.